A backend developer planning a port finds three files that all import one another. Whichever he moves first will need the other two, and he is tempted to choose a sequence by feel.

The dependency-map prompt of the Claude Code Migration Kit (`prompts/01-dependency-map.md`) takes that decision away from intuition. It requires two results to be computed from the graph "in the script, not by judgment." The first is the migration order, which is topological: files with no in-repo dependencies come first, and the order works upward from there. The second is the set of strongly connected components, the groups of files that can each reach one another through dependencies. Every component bigger than one file is a cycle, and a cycle migrates as a single batch. His three files would therefore move together as one batch.